SaaS connectors in Claude Tag follow one of two dedicated-account patterns. For tools with native service accounts, such as Datadog, Snowflake, and Sentry, create a service account in that tool's admin, scope it to the project or a read-only role, and use its API key. For tools without service accounts, such as Linear and Asana, create a dedicated user seat for the agent and use a personal access token from that seat.